Rosa leads an operations team and wants a notification both when an enforcement action is opened and when it is resolved. She asks an engineer for a working starting point to copy.

The Anthropic Terraform provider's documentation for `anthropic_beta_organization_webhook` gives an example covering these two events. It subscribes to `user_profile.enforcement_action_opened` and `user_profile.enforcement_action_resolved`, and it fills in a placeholder HTTPS `url` and a sample `name`:

```terraform
resource "anthropic_beta_organization_webhook" "example_beta_organization_webhook" {
  enabled_events = [
    "user_profile.enforcement_action_opened",
    "user_profile.enforcement_action_resolved",
  ]
  url  = "https://example.com/anthropic-webhooks"
  name = "Enforcement actions"
}
```

Rosa's engineer swaps the `example.com` address for the team's real HTTPS receiver, since that value is only a placeholder, and can change the label to anything that suits them.